# Code review: retry settings for a nightly Claude Code job

The change under review adds these environment variables to an unattended job that uses subagents:

```bash
export CLAUDE_CODE_RETRY_WATCHDOG=1
export CLAUDE_CODE_OVERLOADED_RETRY_BASE_DELAY_MS=60000
export CLAUDE_CODE_OVERLOADED_RETRY_MAX_DELAY_MS=120000
export CLAUDE_CODE_RETRY_WATCHDOG_MAX_SUBAGENT_MODEL_LIMIT_WAIT_MS=900000
export CLAUDE_CODE_NONSTREAMING_TIMEOUT_RETRIES=8
```

**Line 1: approved.** The watchdog is meant for unattended sessions. It continues retrying `429` and `529` capacity errors after `CLAUDE_CODE_MAX_RETRIES` is used up, although certain responses, such as one carrying `x-should-retry: false` on v2.1.311 or later, end the retries.

**Lines 2 and 3: remove.** Both shape the backoff between retries of a `529` overloaded error, and neither does anything while the watchdog is `1` or when the rejected request was sent in fast mode. Line 2 is also out of range. The starting delay (v2.1.292 or later) defaults to 500 and goes no higher than 32000. The ceiling on line 3 (v2.1.296 or later) defaults to 32000 and accepts up to 300000, but 120000 is above 64000 and would need v2.1.323 or later.

**Line 4: approved on v2.1.336 or later.** With the watchdog set, a subagent's request waits at most 15 minutes for a per-model weekly limit, such as the Opus limit, to reset. There is no cap by default. On a Fable model, the value covers the session and weekly limits too. It fails or retries by the same rules as `CLAUDE_CODE_RETRY_WATCHDOG_MAX_USAGE_LIMIT_WAIT_MS`, and should someone add that variable later, the smaller cap wins.

**Line 5: lower it.** This setting (v2.1.285 or later, unset by default) limits re-sends of a timed-out non-streaming request, which fails at the limit. A response too slow to generate within the timeout will time out on all eight re-sends, so `0` fails sooner.